Four decades is the span of commercial real estate and structured finance intelligence that Trepp says its Claude marketplace connector brings to a user's AI, and Trepp calls that intelligence trusted. Anyone without a Trepp client relationship is pointed to an access request page, https://www.trepp.com/request-more-info-on-treppmcp-claude. The connector covered by that request is TreppMCP.